**Q: Will my cloud bill have a separate line for each Claude model if I use Claude Platform on AWS or Claude in Microsoft Foundry?**

You'll get one line item on either platform. Claude Platform on AWS bills through AWS Marketplace in Claude Consumption Units (CCUs), an invoicing unit priced at $0.01 USD each, and your AWS bill carries a single CCU line item.

Claude in Microsoft Foundry follows the same pattern through the Azure Marketplace: usage is billed in CCUs, and the Azure bill shows a single CCU line item. Each model's token usage is rated at its own per-model price first, then converted to CCUs before being reported to the marketplace.